**Q: I have an Admin API key with `read:org_audit`. That's a read scope, so it should be enough to validate a plugin marketplace repo, right?**

It isn't. The Validate Plugin Marketplace Repository endpoint (`POST /v1/organizations/plugin_marketplaces/validate_repository`) needs an Admin API key that carries one of two scopes: `read:plugins` or `write:plugins`. Either one works. The `read:org_audit` scope does not grant access, and `read:compliance_org_data` doesn't either.

To check whether a marketplace in a public GitHub repository would synchronize into claude.ai, use a key with one of the plugin scopes. Your organization must also be a Claude Enterprise organization without HIPAA readiness enabled, because the Plugins API is unavailable otherwise.